The **Auto-connect** and **Auto-connect with your identity provider** switches, which sign users in to a managed MCP server without a click in Claude Desktop 20.10192.0 or later, share two limits. Claude Desktop keeps the sign-in only if the account has the user name or email address of the person signed in to Claude Desktop. It also skips any server that the user disconnected or switched off. One exception applies to the account check: **Auto-connect** skips it where Claude Desktop doesn't know who the user is, for example when the organization uses an API key for the model provider.